Meerko is a plugin listed on the Claude marketplace at claude.com/marketplace/plugins/meerko. Its listing calls it "the open-source outbound engine" and describes four jobs: finding B2B (business-to-business) leads, verifying their work emails, sending email sequences from the user's own Gmail or Outlook, and sorting and answering the replies that come back. The listing also states a default behavior: every email waits for the user's approval.